**Worked example: a liability cap under the commercial-legal practice profile**

This example follows one clause through the practice profile used by the commercial-legal plugin in Anthropic's claude-for-legal repository. Suppose a counterparty is buying the company's product.

**Step 1: settle the side.** A skill that reviews a contract against the playbook first determines which side the company is on, which is usually evident from whose paper it is. Here the company is the vendor, so the sales-side playbook applies. Had the side been unclear, the skill would ask. Positions never cross from one side's playbook to the other side's contracts.

**Step 2: check "The one thing".** This entry is the deal-breaker the user named for sales-side deals, and a sales-side review looks at it before anything else.

**Step 3: compare the cap.** The Limitation of liability entry records a standard position, acceptable fallbacks, never-accept positions and accepted carveouts. Fallbacks reflect what signed agreements show the team actually accepts. A note captures any delta between stated and actual positions found in the seed documents, the agreements shared during the interview. The template's sample note reads:

> "Stated standard is a 12-month cap. 3 of 5 reviewed agreements closed at 24 months. Treating 24 months as an acceptable fallback."

Under that note, a 24-month cap counts as an acceptable fallback. Governing law and venue follow a different layout, with Preferred, Acceptable, Escalate and Never lists.

**Step 4: consult Escalation.** The table there shows each approver, what that person can approve without escalation, the next person up, and the channel. Dollar thresholds follow, then the automatic escalations. If the team listed unlimited liability among those, as the template's example does alongside unfavorable IP, an uncapped clause escalates whatever the dollar value.